An incoming message in the email-agent demo (anthropics/claude-agent-sdk-demos, written in TypeScript) goes through two steps in a fixed order: it is stored in the database, and afterwards the listeners get to see it. Listeners are scripts whose handlers react to events and act through context methods such as `notify` or `starEmail`. The Listeners specification expresses the two steps like this for every newly fetched email:

```typescript
await this.storeEmail(email);
await this.listenersManager.checkEvent("email_received", email);
```

The loop containing these calls is the body of `syncEmails()` on the `EmailSyncService` class.